**Rebuilding the history before returning a result**

Start with what the user first asked. Next add the assistant turn that paused, keeping the `text` block, the `server_tool_use` block named `code_execution`, and each `tool_use` block with a `caller` that still has `type` and `tool_id`:

```json
{
  "type": "tool_use",
  "id": "toolu_def456",
  "name": "query_database",
  "input": { "sql": "<sql>" },
  "caller": { "type": "code_execution_20260120", "tool_id": "srvtoolu_abc123" }
}
```

Finish with a user message holding the tool result. That sequence is what the Claude API expects when programmatic tool calling (Claude calling your tools from code, with code execution version `code_execution_20260120` or later) resumes, and it goes in the `messages` array.